**`user.mcp_elicitation_response`: answering an elicitation (Managed Agents on Amazon Bedrock, beta)**

`user.mcp_elicitation_response` is the event an application sends after showing a person the request in an `agent.mcp_elicitation` event, which an MCP server raises when it needs that person to act. Its `mcp_elicitation_id` must be the `id` of the elicitation event. Meanwhile the tool call waits, unless a `user.interrupt` reaches the thread. There is no default answer and no time limit, but an answer is possible only while the session accepts events, and a terminated or archived session accepts none.